**Worked example: setting up an equity research desk in Claude Code**

Suppose an analyst wants to use Anthropic's Claude for Financial Services repository (anthropics/financial-services) from Claude Code. The analyst begins by adding the marketplace and installing `financial-analysis`, which carries the core skills and connectors and is meant to be installed first.

```bash
claude plugin marketplace add anthropics/financial-services
claude plugin install financial-analysis@claude-for-financial-services
```

A choice comes next, because the repository offers two kinds of components. Vertical plugins bundle skills, slash commands and data connectors by financial-services vertical, and they can be installed alone by someone who wants `/comps`, `/dcf`, `/earnings` and the connectors without a full agent. Named agents run a whole workflow, and each one ships as a Cowork plugin and as a Claude Managed Agent template deployed via `/v1/agents`.

This analyst wants both kinds, so the vertical skill bundle and one agent are installed with the same `@claude-for-financial-services` suffix:

```bash
claude plugin install equity-research@claude-for-financial-services
claude plugin install market-researcher@claude-for-financial-services
```

The Market Researcher takes a sector or theme and returns an industry overview, a competitive landscape, peer comps and an ideas shortlist. It is one of three research and modeling agents. The Earnings Reviewer moves from an earnings call and filings to a model update and then to a note draft. The Model Builder builds DCF (discounted cash flow), LBO (leveraged buyout), 3-statement and comps models live in Excel.

After installation, the README says, skills fire automatically when relevant, slash commands including `/comps`, `/dcf`, `/earnings` and `/ic-memo` are available in the session, and agents appear in Cowork dispatch.